**Many messages back in Ruby, one in Python, PHP, C# and Go**

Code ported to Ruby may treat the outcome of a finished Claude tool run as a single message, and that assumption is wrong there. It holds for Go's `RunToCompletion(ctx)`, C#'s `RunUntilDoneAsync()`, PHP's `runUntilDone()` and Python's `until_done()`. The Ruby SDK's beta tool runner instead returns every message, through a method named `run_until_finished`. Read `content` on each element rather than on the return value:

```ruby
messages = runner.run_until_finished
messages.each do |msg|
  puts msg.content
end
```